**Decision guide: choosing an assessment skill in the Rootly plugin for Claude**

Four skills in the Rootly plugin from the Claude marketplace deal with judging the state of a system or a change. The question being asked determines which one fits.

**Is this change ready to ship?** Use `deploy-check` before deploying something such as a branch or a PR (pull request). It examines the proposed deploy's diff, its review and test evidence, its rollout safeguards, and Rootly incident context. The result is a recommendation of GO, CAUTION, or NO-GO, accompanied by reasons.

**Is this service working normally?** Use `service-health`. From errors, latency, traffic, and the baselines for each, it assesses whether a service is down, healthy, or deteriorating. Zero-traffic questions, recurring spikes, health checks, and trends are among its intended uses.

**A page or alert has arrived. What should happen to it?** Use `alert-triage`, which takes a single Rootly alert or an alert group and recommends one of four outcomes:

1. Open an incident.
2. Attach it to an existing incident.
3. Wait, with a clear condition for rechecking.
4. Dismiss it as verified noise.

**Something has failed, or an incident is already active.** Use `incident-response`. This skill investigates outages and active incidents with Rootly context. It suits requests to investigate a failure, assess impact, compare incidents that are happening at the same time, or choose mitigation or responders.